**One of my threads has a null `parent_thread_id`. Is it orphaned?**

*I dumped the threads for a multiagent Claude Managed Agents session, and one has no parent. I was about to filter it out as bad data.*

Keep it, because that's the primary thread. In the Managed Agents beta, a null `parent_thread_id` marks a session's primary thread, and every thread with a non-null value is a child thread. With the Python SDK, null shows up as `None`:

```python
threads = list(client.beta.sessions.threads.list(session.id))
primary = next(t for t in threads if t.parent_thread_id is None)
children = [t for t in threads if t.parent_thread_id is not None]
```

The split is useful for live previews. The session-level stream previews the primary thread's text, while a child thread's previews appear only on that child's own thread stream.